Suppose a harness on the Claude API falls back to another model mid-conversation and adds a banner about the fallback to its system prompt, and the banner remains in later requests. Under preserved thinking, that lasting change is an edit to what precedes the earlier thinking blocks. A prompt that depends on the last responder, or a tool list rebuilt for the route and kept afterward, has the same effect. Depending on what changed, the pattern is `system_rerendered`, `tool_set_changed` or `tool_schema_changed`.